**Worked Example: A Parent Page That Hosts and Talks to a Zoom iframe**

Suppose a site shows a Zoom meeting page inside an iframe and tells it which meeting to join. The pieces below come from the Web SDK Embedding guide of the Zoom plugin, a partner-built Claude plugin in Anthropic's knowledge-work-plugins repository.

The parent page declares the frame at 100% width and 600px height with no border:

```html
<iframe
  id="zoom-frame"
  src="https://your-app.com/meeting-page"
  allow="camera; microphone; display-capture; autoplay; clipboard-write"
  sandbox="allow-scripts allow-same-origin allow-forms allow-popups"
  style="width: 100%; height: 600px; border: none;"
></iframe>
```

To start the meeting, the parent sends a typed message through `iframe.contentWindow.postMessage`, naming an explicit target origin:

```javascript
const iframe = document.getElementById('zoom-frame');
iframe.contentWindow.postMessage({
  type: 'JOIN_MEETING',
  meetingNumber: '123456789',
  password: 'pass'
}, 'https://your-app.com');
```

The meeting page answers through `window.parent.postMessage`. The guide's example uses `'*'` as the target origin here:

```javascript
window.parent.postMessage({
  type: 'MEETING_STATUS',
  status: 'joined'
}, '*');
```

Either side receives messages with a `message` listener. It compares `event.origin` with a trusted domain first, returns early on a mismatch, and only then switches on the message's `type`:

```javascript
window.addEventListener('message', (event) => {
  if (event.origin !== 'https://trusted-domain.com') return;

  const { type, ...data } = event.data;

  switch (type) {
    case 'MEETING_STATUS':
      handleMeetingStatus(data);
      break;
    case 'LEAVE_MEETING':
      handleLeaveMeeting();
      break;
  }
});
```

For mobile screens, the guide offers a responsive layout. The iframe goes in a centered `.zoom-container` with a max-width of 1280px and gets 100% width, 100vh height and a 720px max-height. On screens up to 768px wide, its height becomes `calc(100vh - 60px)` to account for mobile browser chrome.